Slideworks is a plugin listed in the Claude marketplace. Its listing describes it as a way to build consulting-grade PowerPoint decks, and it names the material those decks are made from: a library curated by Slideworks itself. The phrase "consulting-grade" is the listing's own description of the quality of the resulting presentations.